A report often gets better over several passes, and a Claude skill can build those passes in. In Anthropic's sample, Claude drafts the report, runs a validation script to find missing sections, inconsistent formatting and data validation errors, then fixes issues, regenerates affected sections and re-validates until a quality threshold is met, and finally formats, summarizes and saves it. The design relies on explicit quality criteria, validation scripts, iterative improvement and knowing when to stop. "The Complete Guide to Building Skills for Claude" names it iterative refinement, its third pattern, for output whose quality improves with iteration.